**Briefing: file transfers with connectors in Claude**

Claude's changelog entry "Transfer files with connectors" announced that file transfers with connectors are generally available. A connector links Claude to another app, and an app linked this way is called a connected app. With file transfers, users can ask Claude to send their files to supported connected apps and to save files from those apps.

**What moves, and in which direction.** Transfers run both ways. Going out, a user asks Claude to send a file to a connected app. Coming in, a user asks Claude to save a file that the app offers. The changelog's example is an outbound one: putting a deck that Claude made into the user's cloud storage.

**Which apps count as supported.** The feature works with directory connectors whose developers have added file support. Two conditions are contained in that statement. The connector is a directory connector, and its developer has added support for files.

**Where it runs.** File transfers are generally available on these surfaces:

- the web
- Claude Desktop
- iOS
- Android
- Claude Code, except Claude Code on the web

The one exception is easy to misread. Claude on the web is on the list, and so is Claude Code, but Claude Code on the web is excluded.